**Q: Can I force a Claude Enterprise user to log out of all their sessions from a script? Someone lost a laptop.**

Yes, through Admin API user management. Signing members out everywhere is a beta capability, and it belongs to the `write:members` scope on an Enterprise Admin API key. That scope also changes member roles, removes members, and creates and withdraws invites.

If your script has to find the person first, add `read:members`, because the write scope doesn't cover read endpoints. With `read:members`, a key can list and look up members and invites, and it can read roles along with their permissions. Neither scope is a Compliance API scope, so the primary owner is the one who can select them.